# Troubleshooting: ChEMBL is missing from `/mcp` in Claude Code

**Symptom.** You want Claude Code to use the ChEMBL connector, which gives Claude access to EMBL-EBI's database of bioactive molecules, but running `/mcp` doesn't show it.

Work through these checks in order.

**1. Confirm that ChEMBL is connected in Claude.** Claude Code uses the connector after it has been connected in Claude. As an individual user, open Settings > Connectors, find "ChEMBL", and click "Connect".

**2. Confirm the account.** Claude Code has to be signed in with the same Claude account that has the connector. To switch accounts, run:

```
/login
```

**3. Restart Claude Code.** A restart follows the sign-in step and comes before you check the list.

**4. Look in the right part of the list.** Run:

```
/mcp
```

The connector belongs in the claude.ai section of the list.

**5. Reveal unused connectors.** If ChEMBL still isn't shown, go to the end of the claude.ai section and select "Show unused connectors".

**Trying it out.** Once the connector is listed, a compound optimization question makes a reasonable first request, since the connector supports that work along with structure-activity relationship (SAR) analysis. One such prompt asks about drug-likeness:

```
What are the ADMET properties for aspirin? Does it pass Lipinski's Rule of Five?
```

Another asks for related molecules:

```
Find structural analogs of imatinib with similarity > 85% and compare their target selectivity profiles
```